Inside the Anthropic skills repository (github.com/anthropics/skills), the folder `skills/claude-api` holds an open-source Agent Skill that also came bundled with Claude Code. Its purpose is to give Claude current reference material, spanning eight languages, for work on Claude Managed Agents and the Messages API. Anthropic released it on April 29, 2026 under the name Claude API skill.